**Short host aliases and mail certificates in self-hosted Managed Agents**

An alias like `smtp-internal` may lead to the right machine and still be absent from that machine's certificate, which might list only `smtp.example.com`. A self-hosted Claude Managed Agents server configured with the alias reports `the certificate is not valid for the configured host`, both in its log and via the `check-mail` command. Swapping the alias for the listed name resolves the error. Make that swap in the `mail.host` setting, followed by a restart of the server.